The write-spec skill in Anthropic's product-management plugin says that the Problem Statement of a product requirements document (PRD) should describe the user problem in 2-3 sentences. It should say who experiences the problem and how often, and state the cost of not solving it in terms of user pain, business impact or competitive risk. The skill asks that this be grounded in evidence: user research, support data, metrics or customer feedback.